Under the portfolio-rebalance-review skill in Anthropic's Claude for Financial Advisors plugin, the 30-day wash-sale window runs both before and after a sale. The check covers only household accounts whose holdings and transaction history were actually gathered. A held-away account for which the advisor supplied no holdings falls outside it, as does a connected account whose feed returned no cost basis or tax-lot detail. Where the check couldn't reach the whole household, Claude names the accounts covered and those not covered, and carries that scope into the memo's wash-sale line rather than a bare "yes".